**Two identifier systems meet when importing into Terraform**

Slack knows a channel as something like `C0123456789` and a workspace as something like `T01ABCD2EFG`. Importing either into Terraform for Claude Tag (beta API, Claude Enterprise organizations only) calls for a different value. For a workspace, call List Slack Workspaces, take the `slws_` ID, and target an `anthropic_beta_claude_tag_slack_workspace` address. For a channel, find its `slch_` ID and write:

```hcl
import {
  to = anthropic_beta_claude_tag_slack_channel.incidents
  id = "slch_011CZkZmRt4vNq8sHbYw2KdX"
}
```